Guidance that should shape just one person's Claude conversations, and that nobody else can see or change, belongs in individual user instructions. Guidance that should reach everyone in the organization across chat, Claude Cowork, and Claude Code sits one level up: Owners and Primary Owners on Team and Enterprise plans write it as organization instructions. Claude supports both levels, and they differ in who sets them, how far they reach, and who can view them.